**Q: What permissions do Zoom OAuth apps usually ask for? I want to touch meetings and recordings, and maybe phone stuff later.**

These permissions are called scopes. The authentication guide in the Zoom plugin (Anthropic's knowledge-work-plugins repository) lists eight common ones, in read and write pairs:

| Scope | What it allows |
|---|---|
| `user:read` | Read user profile |
| `user:write` | Update user profile |
| `meeting:read` | Read meeting data |
| `meeting:write` | Create/update meetings |
| `recording:read` | Access recordings |
| `recording:write` | Manage recordings |
| `phone:read` | Read Zoom Phone data |
| `phone:write` | Manage Zoom Phone |

For meetings, `meeting:read` covers reading data and `meeting:write` covers creating and updating. Recordings use the `recording:` pair, and Zoom Phone uses the `phone:` pair.